**I've got a skill on the Claude platform and want to add a new version of it. I assume that's a POST to the skill's versions path, with no version in the URL?**

Yes, that is correct. In the Claude platform's beta Skills API, the operation is called Create Skill Version, and it is a `POST` request to the versions path of the skill:

```
POST /v1/skills/{skill_id}/versions
```

The only placeholder in the URL is `{skill_id}`, which identifies the skill that receives the new version. No `{version}` segment appears in this path. The HTTP method matters here, because a `GET` on the same path is a different operation, List Skill Versions.